**Q: Did Claude Fable 5 change what Base44's PMs and designers were willing to work on?**

According to Anthropic's July 2026 customer story, Yoav Orlev, Head of Product at Base44, began encouraging it. Because the team knew it could trust Claude Fable 5 with complex tasks, he urged product managers and designers to build in parts of the platform they had previously been unwilling to touch for fear of breaking anything. In Orlev's words, "Fable has given us the confidence to make bolder moves with the business." He added: "It's bringing the product to a whole new area and possibilities that before that we were, I would say, scared to do."